"I gave him the money yesterday, so why is he still on the waiting list?" asks the office manager at a car-rental software company. An analyst had asked for a bigger Claude allowance, and the company's internal tool simply wrote a higher number for him.

That tool calls `POST /v1/organizations/spend_limits` in the Spend Limits API, which serves Claude Enterprise organizations. The endpoint writes the per-user override, meaning the cap for that one member, and does nothing else. The analyst's spend limit increase request is a separate resource, so it stays pending even though his cap has gone up.

A pending request is resolved through its own endpoints: `POST /v1/organizations/spend_limit_increase_requests/{id}/approve` or `POST /v1/organizations/spend_limit_increase_requests/{id}/deny`. Approving resolves the request and writes the override in one call. These `POST` endpoints need an Enterprise Admin API key with the `write:spend_limits` scope.